**Near-identical payee names in a 1099 list**

Two records that differ only by a middle initial may be one contractor, or they may not be. When payments from the ledger and payment processors are added up per payee for 1099 purposes, such likely duplicates are flagged so a person can review them, and they are never joined automatically. Totals are still summed across sources for each individual or business. Claude follows this approach under the instructions of `tax-season-organizer`, a skill that Anthropic ships in its small-business plugin.